**Adding Claude API support to a Rust project**

To bring Claude API access into a Rust project, install the Anthropic SDK for Rust with one Cargo command. The crate's name is simply `anthropic`, so the command to run is:

```sh
cargo add anthropic
```

What this adds is pre-release software: the SDK is in public beta, and later versions may include breaking changes that call for updates to code written against it.